**When `/invite @Claude` can't add an app**

`/invite @Claude` is the Slack command that brings Claude into a channel for Claude Tag. It fails in some channels, with Slack saying that you can't add apps there. That response identifies the channel as either a Slack Connect channel, one shared with another company, or a guest-restricted channel. Move to an internal channel and try Claude Tag there instead.